**Interview question for an agent engineer, with a strong answer**

*Question:* "You give Claude a database tool through the Claude API and enable thinking. At which points in the conversation can Claude reason, and what controls that?"

*Strong answer:* "I'd lay out the exchange first. Request one sends the tools configuration and the user's message, and Claude returns thinking, text and a tool use request. Request two resends all of those blocks along with the `tool_result`. Request three keeps the earlier inputs and output and appends the next `user` turn.

"Reasoning appears in the first response. It appears again in the third, because a new `user` turn outside the tool use cycle leads Claude to produce a new thinking block and go on from there. That block counts toward the context window, the working memory for the request.

"The second response is the variable one, and interleaved thinking governs it. Interleaved thinking means Claude can think between tool calls, including once it has seen what a tool returned. Without it, Claude replies to the query results with text alone and does no more thinking before the user speaks again."

*Follow-up:* "How do you get interleaving?"

"It depends on the thinking mode. With adaptive thinking, where Claude determines its own thinking allocation, interleaving comes automatically. With manual extended thinking, support varies from model to model, so I'd confirm it for the exact model before designing around it."

*Weak answers* claim that Claude always reasons over tool output, or that manual extended thinking interleaves on every model.